Every run of a schedule fails, but new runs keep being attempted: on a self-hosted Claude Managed Agents server, that pattern belongs to a scheduled deployment in the active state, and the failures stop only once you fix the error reported in its runs. Compare the case where someone archived the agent behind a schedule. The server then moves the scheduled deployment to the archived state, and you need to create another scheduled deployment with an agent that is active.